**We use customer-managed encryption keys with Claude Enterprise. If our key gets disabled, what happens to local session transcripts in the Compliance API?**

Normally, transcripts of local sessions (those on users' machines) are encrypted under your key and returned as usual. While the key cannot be used, for example because it is disabled, revoked, or unreachable, `GET /v1/compliance/apps/sessions/local/{session_id}/messages` responds with 503 Service Unavailable for the affected pages in place of transcript content.

The API never reports those messages as `not_captured`, so a key problem will not show up under that label. The other two endpoints are unaffected: you can still list sessions and retrieve a session's metadata.